**Q: What happens at the end of the commercial-legal cold-start interview, once the questions are over?**

After the practice profile (the file holding your team's playbook and preferences) is written, the `cold-start-interview` skill in Anthropic's claude-for-legal repository gives Claude five closing steps:

1. Show a summary of the profile, not the whole file, and ask what it got wrong.
2. Prompt you to connect a research tool.
3. Propose starter skills based on the pain point you named. If renewals sneak up on you, for instance, it can offer the renewal tracker.
4. Offer a test run: "Want to throw a contract at me and see how I do with the playbook I just learned?"
5. Close with a note that anything you answered can be changed.